**Style guide: wording the `content` of async tool results (Claude Messages API)**

Async tools let an application reply to a slow tool call with a `tool_result` marked `status: "running"` and send further `tool_result` blocks, called late results, under the same `tool_use_id`. Claude can call the declared `wait` tool when it has nothing to do until more arrives. Use these conventions when wording late results.

**Partial output keeps the running status.** To report while the work continues, send a late result that is itself a running result:

```json
{
  "type": "tool_result",
  "tool_use_id": "toolu_01",
  "content": "Job 12: 120 of 228 tests done so far. FAILED test_login",
  "status": "running"
}
```

**Three ingredients per update.** Include the job ID, words that say the work is unfinished ("so far" in the example), and new output. The job ID is the one thing that may repeat. If `FAILED test_login` went out in this update, the next one leaves it out.

**Always write a closing line.** Sometimes the last piece of output has already traveled in a running result. The call's latest result still says `running`, so end it with a brief final result. A final result doesn't need a `status`:

```json
{
  "type": "tool_result",
  "tool_use_id": "toolu_01",
  "content": "Job 12 has finished."
}
```

**Don't close with nothing.** A result with `status` set to `completed` and no `content` passes the API's checks, so no error warns you about it. The risk shows up afterward: Claude might call `wait`, expecting further output from a call that has ended. One short sentence is the recommended way to close.

**Stop after the final result.** Discard any output that turns up later.